To save time, a recruiting-software engineer generated 250 "ideal" job-posting rewrites with a model and now scores his Claude API rewriting feature by similarity to them. He wants to keep the test cases while getting scores he can trust.

When an eval's reference answers came from a model, two routes are open. One is to prefer a rubric or a pairwise judge over reference similarity, since matching model-written references rewards imitating that model rather than being right. The other is to have a human verify a sample of the references first.

One rule has no workaround. If he is comparing model A with model B, model A's outputs must never be used as gold, the answers treated as correct. He should also tag the references with their origin, including which model wrote them.